"Common Build Errors and Solutions" is a troubleshooting guide for the Windows Meeting SDK that ships inside the Zoom plugin for Claude. The plugin is partner-built and lives in the GitHub repository anthropics/knowledge-work-plugins, where the guide's path is `partner-built/zoom-plugin/skills/meeting-sdk/windows/troubleshooting/build-errors.md`. Its opening claim is that the Zoom Windows SDK has several header dependency bugs that cause compilation errors. It then goes through the most common of these issues, giving symptoms, a root cause and a solution for each one.